**Q: When I update a Claude Managed Agents agent with one new entry in `tools`, it gets merged into the existing list, doesn't it?**

A: It doesn't. Arrays in an update are a full replacement, so send the complete `tools` list you want. Fields that you omit are preserved. Each update, sent to `/v1/agents/$AGENT_ID` or made with the `ant` CLI, creates a new version of the agent:

```bash
ant beta:agents update --agent-id "$AGENT_ID" --version "$AGENT_VERSION" --system "..."
```

The `version` field is optional. Passing the current version acts as a concurrency guard, and a mismatch returns 409. Leaving it out gives last-write-wins behavior. After an update, Anthropic's launch-your-agent skill changes its saved `AGENT_VERSION` to the version that was returned.